# How to run a desktop task with the Python tool runner

These steps use the Anthropic Python SDK's beta tool runner with `computer_toolset_20260801`, a single `tools[]` entry that offers the model desktop tools such as `screenshot`, `left_click` and `type`.

**1. Write a driver.** The SDK has no built-in desktop driver, so subclass `BetaAbstractComputerToolset20260801` and wrap your own backend (xdotool, a VNC client, a remote-desktop API). Forward the options to the base class, and order `close()` as shown:

```py
from anthropic.tools.computer import BetaAbstractComputerToolset20260801

class MyDesktop(BetaAbstractComputerToolset20260801):
    def __init__(self, backend, **options):
        super().__init__(**options)
        self.backend = backend

    # tool methods such as screenshot, left_click and type go here

    def close(self) -> None:
        super().close()
        self.backend.close()
```

`super().close()` comes first because it waits for calls in flight. The backend shuts down only after that.

**2. Pass the instance in `tools`.** Here `confirm` is your own function, asked before each call runs. Only `True` approves a call, and the constructor requires a `confirm` while `type`, `key` or `hold_key` is enabled.

```py
from anthropic import Anthropic

with MyDesktop(backend, confirm=confirm) as desktop:
    runner = Anthropic().beta.messages.tool_runner(
        model="claude-sonnet-5-6",
        max_tokens=1024,
        tools=[desktop],
        messages=[{"role": "user", "content": "Open the calculator and compute 17 * 23."}],
    )
    for message in runner:
        print(message)
```

**3. Keep ownership of cleanup.** The tool runner never closes the desktop. Closing it is your job, and the `with` block above does it.

**4. Expect ordered execution.** When one turn contains several computer actions, the runner performs them in sequence and halts at the first that fails or is refused. A click that fails therefore prevents the typing queued after it in that turn. Non-computer tools requested in the same turn still run.